`client.beta.messages.create` in the Anthropic Python SDK makes an on-demand compaction request (beta) when given a `compaction` argument and the beta name. Claude then returns a summary in place of a reply. The history is typed as a list of `BetaMessageParam`, imported from `anthropic.types.beta`:

```python
import anthropic
from anthropic.types.beta import BetaMessageParam

client = anthropic.Anthropic()

history: list[BetaMessageParam] = [
    {"role": "user", "content": "Help me name the entities for a recipe app."},
    {"role": "assistant", "content": "Start with Recipe, Ingredient, and Step."},
    {"role": "user", "content": "Now suggest field names for Recipe."},
]

response = client.beta.messages.create(
    model="claude-opus-5-6",
    max_tokens=16000,
    betas=["compact-2026-09-04"],
    messages=history,
    compaction={"type": "summarize"},
)
```